**What counts as a runner infrastructure problem in oncall-kit's example playbook?**

The fictional runner-infra triage reference in Anthropic's oncall-kit names four symptoms for this class of CI failure:

- Jobs are queued but not starting, and queue age is climbing.
- Jobs start and then die mid-run, from out-of-memory (OOM), disk or network trouble.
- One runner class is unhealthy while the others are fine.
- The cloud provider returns capacity errors because an instance type is unavailable.

The list is example content from the kit's made-up webshop-CI universe. A team's real list is drafted by the `oncall-setup` Mine phase from its own incident history.